**When the tool an agent needs is hosted somewhere else**

Some jobs depend on a tool, dataset or service that sits outside Claude Platform. A Claude Managed Agents agent gets to it by connecting to a server that speaks the Model Context Protocol (MCP). Before adopting this route, note that a session is stateful and its transcript remains stored until you remove it, so zero data retention (ZDR) eligibility is absent unless you run self-hosted Managed Agents under Legacy ZDR. The feature that makes the connection is the MCP connector, offered in beta under the header `managed-agents-2026-04-01`.